A command-line tool written in Rust manages a room full of 3D printers. Its author wants Claude to check print queues and reassign jobs through his own functions. A friend's TypeScript project got the whole call-run-reply cycle handled automatically, and he is looking for the same helper in the Rust SDK.

His friend was using the tool runner, a beta feature of the Claude SDKs for C#, Go, Java, PHP, Python, Ruby and TypeScript. Rust is not among them.

In Rust, an agent with custom tools is built with the manual agentic loop. His program calls the Messages API, detects Claude's tool use requests, executes the matching functions, sends back a `tool_result` for each call, and repeats until Claude stops calling tools. If part of the product is later written in one of those seven languages, that part can use the runner.